**`reason` values when `$.ui.notify` doesn't send**

`{ isSent: false, reason }` is what `$.ui.notify` resolves to when a Claude Code mod's terminal notification isn't sent.

| `reason` | Cause |
| :- | :- |
| `disabled` | `preferredNotifChannel` is `notifications_disabled` |
| `no-channel` | The setting is `auto`, and Claude Code has no notification it can send to this terminal |
| `refused` | Another mod's `ui.notify` hook answered instead of Claude Code and sent nothing |
| `no-surface` | No terminal (`-p` run, Agent SDK, desktop app, VS Code extension, cloud session), or the call came before session start during mod loading, or during exit |